To get the agent ID that a session on your own Claude Managed Agents server needs, create the agent as you would on the hosted Managed Agents service, but direct the request at the self-hosted server. Be ready for the server to refuse the model that the agent names. SDK code and `ant` commands pick up the server address from the environment, while a hand-written HTTP request carries the address in its URL. In such a request, `https://api.anthropic.com` has to be replaced with `$ANTHROPIC_BASE_URL`.